Because spiffe-helper is the process that asks for the JWT-SVID identity token in the file-based setup, Idira Secure Workload Access (SWA) identifies spiffe-helper itself. The SPIFFE ID in your Claude federation rule therefore has to reflect where spiffe-helper runs. For a pod in `my-namespace` using the Kubernetes service account `my-service-account`, the ID is `spiffe://prod.example.com/k8s-nodegroup/ns/my-namespace/sa/my-service-account`. It results from the node group's default Kubernetes template, `spiffe://<trust-domain>/<node-group>/ns/<namespace>/sa/<service-account>`.